Two days before opening night, a community theater's stage-management agent no longer has its list of lighting cues. A volunteer removed the note while tidying up, and nobody kept a copy.

If that agent stores notes in a Claude Managed Agents memory store (beta), the text may be recoverable. Memory versions, the immutable `memver_...` snapshots written at every change, belong to the store and aren't deleted along with the memory. Fetch the version containing the cues and hand its `content` to create, `POST /v1/memory_stores/{memory_store_id}/memories`. Update is the rollback route for a live memory, so it isn't the call here. In Python:

```python
version = client.beta.memory_stores.memory_versions.retrieve(
    version_id,
    memory_store_id=store.id,
)
client.beta.memory_stores.memories.create(
    store.id,
    path="/cues/lighting.md",
    content=version.content,
)
```

The recovery depends on that version still being retained. Each version is kept for 30 days after it's written and might be deleted later.